Without asking an Anthropic account team, an admin of an eligible standalone Claude API or Claude Platform on AWS organization can now enable a feature directly in Claude Console. That feature is the Compliance API, which Anthropic's changelog announced as generally available and self-serve. The change applies to admins of those two kinds of organization, provided the organization is eligible, and the activation is done by the admin in the Console.